A venture investor is reading a forecast for a new company that loses money early and later uses those losses to cut its tax bill. He wants to know what that tab should obey.

The 3-statement-model skill in the model-builder plugin of Anthropic's financial-services repository gives these checks for a net operating loss (NOL) schedule:

- Beginning NOL is zero in Year 1 for a newly formed business.
- NOL is generated only when earnings before tax (EBT) are below zero, since losses must be realized.
- The schedule's deferred tax asset ties to the balance sheet.
- NOL utilization is at most 80% of EBT, the post-2017 federal limitation.
- The balance cannot go negative, because utilization cannot exceed what is available.
- Tax expense is zero when taxable income is zero or less.

The repository says its contents are not tax advice.